Dynamic filtering in Anthropic's web search tool does not have a fixed effect on token costs, which vary with how much code the model needs to write to filter context. In Anthropic's evaluation published on February 17, 2026, price-weighted tokens decreased for Claude Sonnet 4.6 on both BrowseComp and DeepsearchQA, but they increased for Claude Opus 4.6. To understand one's own costs, Anthropic recommends evaluating the tool against a representative set of web search queries that the agent is likely to encounter in production.